**Q: Is there a number that says it's time to modernize legacy code?**

Anthropic's Code Modernization Playbook offers one figure, and it presents it as a general rule of thumb: 40%. When a team spends more than 40% of its time on maintenance activities rather than on developing new features, the playbook treats that as a clear indicator that modernization could dramatically improve productivity. The figure appears in the playbook's guidance on assessing organizational readiness, where it says organizations should evaluate their current situation across several key dimensions to determine whether the investment will deliver sufficient value. The share of time spent on maintenance is one of those signals.